Mei, a junior developer at a clothing retailer, is starting her first Python script for a returns chat. She wants the connection to Claude and the shop's standing instructions set up once, before any code that handles customer messages.

With the Claude API in Python, she imports the `anthropic` package, creates a client, and stores the system prompt (the instructions that tell Claude its job) in a constant at the top of the file:

```python
import anthropic

client = anthropic.Anthropic()
SYSTEM_PROMPT = ("You answer questions about returns for a clothing shop. "
                 "Unworn items can be returned within 30 days of delivery.")
```

Defining `SYSTEM_PROMPT` once also suits a rule of multi-message chats: the system prompt should stay the same during a conversation. If it changes, some models, including Claude Opus 5.6, can return a 400 error instead of a reply.